**Python behind an auth proxy: where does the API key go now?**

*Our internal gateway checks a bearer token, then forwards to the Claude API, which needs our key. With `anthropic` 2.0.0 I can't pass `api_key` and `auth_token` together. Help?*

Make the gateway token the client's credential and carry the key as a default header:

```python
from anthropic import Anthropic

client = Anthropic(
    auth_token=gateway_token,
    default_headers={"X-Api-Key": api_key},
)
```

That covers only the client side. The Claude API expects one credential per request, so configure the gateway to remove its `Authorization` header before forwarding. What reaches the API is then just the key in `X-Api-Key`, a header the API still accepts. Python SDK v2 uses API version `2026-10-21`, and passing both arguments to the constructor raises `ValueError`.